Every summer Priya, a dental nurse, organises the gathering of her large extended family. This year half of them want a beach, half want fields and footpaths, and her uncle insists on knowing the price and what earlier guests thought before he agrees to anything.

Cottages, a plugin in the Claude marketplace for UK holiday cottages, makes claims that bear on each of these points. According to its listing, it covers properties "across coast and countryside, from romantic hideaways to big family stays", which takes in both camps and a group of her family's size. The listing also says it offers clear pricing and verified reviews, the two things her uncle asked for.

For the decision itself, the listing says users can discover real availability, compare favourites and book, all in one place. Priya starts by adding Cottages to Claude from claude.com/marketplace/plugins/cottages.